**Timeline: a rate-limited Messages call in the Anthropic Go SDK**

Suppose a Go service calls `client.Messages.New()` once, with default settings, while the Claude API is answering 429 Too Many Requests.

**Attempt 1.** The 429 arrives. For most methods, including this one, the SDK treats 429 as retryable, along with connection errors, timeouts, 408 Request Timeout, 409 Conflict and 5xx server errors. An `x-should-retry` response header takes priority over the status: `false` would end the call here, and `true` would cause a retry whatever the status. This response has no such header, so the status decides.

**The pause.** If the response carries `retry-after`, the SDK waits as long as that header says. Without it, the SDK uses a short exponential backoff.

**Attempts 2 and 3.** The default allows up to two retries, which makes three attempts in all. A success on either one returns the message normally.

**The error.** When the last attempt also has a non-success status, the caller receives an `*anthropic.Error`. It contains the `StatusCode`, the `*http.Request`, the `*http.Response`, the JSON of the error body, and the `RequestID` taken from the response headers. The request ID is useful when troubleshooting with Anthropic support.

**Where the timeline differs.** Some create methods, such as `client.Beta.Agents.New()`, are retried in only two cases, to avoid duplicate resources: a 429 response, or a failure to connect that means the request was never sent. They return any other error immediately, even with `x-should-retry: true`. After a server error, or a connection that dropped or timed out once the request was sent, the resource might exist, so check before calling the method again.